**Two ways a clean CSV becomes a reference table in the fraud skill**

Whether a downloaded CSV survives ingestion in the anthropics/healthcare fraud-detection skill depends on its kind. Clean-header files fetched or unzipped under `csv`, `zip` or `mcd-coverage` with `ingest:` are kept, and `ingestLocalCsv()` loads them with:

```
CREATE TABLE AS SELECT * FROM read_csv(glob, …opts)
```

A data.cms.gov DCAT entry is treated differently: its URL comes from data.json, curl downloads a temporary CSV, `ingestCsv()` loads it with an iconv fallback, and the temporary file is then removed. That second route is the `cms-catalog` kind in `fetch-reference.js`.